**`app.ontoolresult` in MCP Apps**

`app.ontoolresult` is a callback on the `App` instance from the TypeScript package `@modelcontextprotocol/ext-apps`. It fires when the host, the Model Context Protocol application rendering the MCP App's UI, pushes a tool result to the app. One such moment is when the tool is first called and the UI renders. A typical handler finds the content item of type `"text"` and displays it, falling back to `"[ERROR]"` if none exists:

```typescript
const serverTimeEl = document.getElementById("server-time")!;

app.ontoolresult = (result) => {
  const time = result.content?.find((c) => c.type === "text")?.text;
  serverTimeEl.textContent = time ?? "[ERROR]";
};
```